**Q: A workbook of mine pops open the Claude pane every time I open it. How do I stop that for just this one file?**

In Claude for M365, open the add-in's settings and find **In this file** under **Auto-open Claude**. That switch shows the open file's value of `Office.AutoShowTaskpaneWithDocument`, the add-in setting that asks Office to open the Claude task pane with the document. The switch shows this value once you have signed in or connected and the chat has opened.

Turning it off stores `false` in the file, which is Microsoft's documented way to disable automatic opening. It stays off until someone turns the switch back on, which stores `true`. Save the file afterward, because a change in either direction takes effect only once the file is saved.